Evidence of dependence separates the sampling settings to preserve from those to drop when Python code moves to `anthropic` 1.x. A value with no visible purpose is removed. One backed by an A/B comparison on temperature or a written determinism requirement is kept, provided API version `2023-06-01` is in use and the Claude model accepts it. A call pinned to a model already retired by its platform needs a new model before this choice, since that model decides the fate of `temperature`, `top_p` or `top_k`.